A recruitment coordinator at a diabetes clinic keeps notes on who may join a study, who may not, and how to keep volunteers coming back. Her investigator has separate notes on why the dose was chosen. Both want to know where their material belongs in a draft made with the clinical-trial-protocol skill for Claude Code, from Anthropic's anthropics/healthcare repository.

The skill's fixed table of contents separates the two. The investigator's notes fit Section 4, Study Design, which contains 4.1 Overall Design, 4.2 Scientific Rationale for Study Design, 4.3 Justification for Dose and 4.4 End of Study Definition. The coordinator's notes fit Section 5, Study Population: 5.1 Inclusion Criteria, 5.2 Exclusion Criteria, 5.3 Lifestyle Considerations, 5.4 Screen Failures, and 5.5 Strategies for Recruitment and Retention. Both sections are among Sections 1 to 6, which Step 2, the protocol foundation step, generates.